**The `Write|Edit` matcher does not cover Bash**

The `Write|Edit` matcher restricts a Claude Agent SDK hook to the Write and Edit tools. A hook registered this way to protect a file such as `.env` never runs if Claude writes that file through a Bash command. To block Bash writes to a file, use the sandbox configuration in the Python or TypeScript SDK, which applies where the sandbox runs.

```python
"PreToolUse": [HookMatcher(matcher="Write|Edit", hooks=[protect_env_files])]
```